A retail platform gives each of its store brands a separate Claude workspace, and its architect plans a separate Google Cloud Storage bucket for every brand too. A script would add them as brands sign up, with someone watching the Claude Console for errors.

Watching the Console won't catch the risk here. Customer-owned storage, part of the Enterprise Frontier Safeguards (EFS) beta, keeps a workspace's Sealed Safety Data in a bucket you own, and Anthropic limits both the number of buckets and the number of workspaces. Past a limit, data doesn't arrive in your bucket, and the Claude Console shows no error.

The architect should talk to the Anthropic account team before selecting or attaching the bucket whenever the design has more than one bucket or many workspaces.